**The risk of skipping permissions in Claude Code**

A mistaken command is harder to catch ahead of time when Claude Code is free to run commands without asking. For that reason, skipping permissions should be done cautiously. How much approval Claude Code requests before editing files or executing shell commands is adjustable, and the place to configure it is the Claude Code settings file.